After installing Anthropic's extension in VS Code, a new user might wonder whether Claude Code has to be installed separately before the chat panel will work. It does not: the only thing still to do is sign in. The reason is that a copy of Claude Code for the chat panel is bundled inside the Claude Code extension for VS Code.